**Getting the month-end PDF with or without a script**

A user with no script available can still obtain a month-end PDF in Anthropic's small-business plugin by printing it from the xlsx workbook's P&L sheet. Two other routes exist. Claude can render the content and export it with the Desktop connector's print-to-PDF capability, or a script can be run with one of two Python libraries, `reportlab` or `xlsxwriter`. These options for the one-page summary are listed in the month-end-prep skill's Close Packet Format Reference.